Before writing a PHP job that processes a whole organization roster from the Claude Admin API, confirm the installed SDK version and pick the right read method. A result from `$client->beta->organization->users->list(limit: 10)` can be read with `->getItems()`, but that covers a single page. Getting the SDK to fetch the remaining pages calls for `->pagingEachItem()`, which needs PHP SDK 0.55.0 or newer.